Which export a Claude user needs depends on the plan and the role. A person on an individual plan (Free, Pro, Max, or Ultra) gets their data through the personal Claude data export. Pulling the data for an entire company account is a separate task, reserved for whoever holds the Primary Owner role on a Team or Enterprise plan. That Primary Owner-only feature is called the organization data export.